Checking which DM policy is active, who is on the allowlist, which pairing codes are pending and which groups are enabled takes one step in the Telegram plugin for Claude Code: the bare command `/telegram:access`. Adjusting the keys `mentionPatterns`, `chunkMode`, `textChunkLimit`, `replyToMode` and `ackReaction` uses the same skill with its `set` subcommand, in the form `/telegram:access set <key> <value>`, for example `/telegram:access set ackReaction 👀`.